Writing a tool-use loop by hand does not rule out streaming. A developer building an agent on the Claude API with the Anthropic TypeScript SDK can pair two methods within the loop. One is `stream()`, called as `client.messages.stream()`, which lets output be shown while it is generated. The other is `finalMessage()`, which gives the loop the complete `Anthropic.Message` object and handles completion, error and abort states internally. This combination of `stream()` and `finalMessage()` in a tool-use loop is called the Streaming Manual Loop.